**Adjusting method weights in the initiating-coverage skill**

The valuation-methodologies reference of the initiating-coverage skill (equity-research plugin, Anthropic's anthropics/financial-services repository) adjusts the weights of its three valuation methods on four grounds. Higher confidence in forecasts raises the weight on discounted cash flow (DCF). Bull or bear market conditions affect how reliable trading comps are. M&A likelihood lifts the weight on precedent transactions if the company is in play or its industry is consolidating. Company maturity is the fourth ground: mature companies get a higher weight on comps, and growth companies get a higher weight on DCF.